Whether a new Claude Code worktree includes commits you haven't pushed depends on where it branches from. Out of the box it starts clean, matching the remote's default branch (usually `main`); that behavior is the value `"fresh"`. To bring unpushed commits along, choose `"head"`, which uses your current local `HEAD` as the base, or the `HEAD` of the worktree you're in if you're already inside one. These are the only two accepted values, and they belong to the setting `worktree.baseRef`.